**What actually comes in the Sanity plugin on the Claude marketplace? I assumed it was just an MCP server and nothing else.**

It includes more than that. The Sanity plugin, listed in the Claude plugin marketplace on claude.com, is an integration with the Sanity content platform, and it bundles three kinds of components. An MCP server is one of them, so you were right about that part. The other two are agent skills and slash commands. The listing names all three together in its description of the plugin: "Sanity content platform integration with MCP server, agent skills, and slash commands."